`claude_agent_sdk.__version__` holds the installed version of the Python Claude Agent SDK. Parsed into a tuple of integers, it shows whether the SDK is new enough for dynamic workflows (script-driven subagent orchestration), which need 0.2.90 or later:

```python
import re
import claude_agent_sdk

version_match = re.match(r"(\d+)\.(\d+)\.(\d+)", claude_agent_sdk.__version__)
sdk_version = tuple(int(g) for g in version_match.groups()) if version_match else (0, 0, 0)
assert sdk_version >= (0, 2, 90), (
    f"claude-agent-sdk {claude_agent_sdk.__version__} is too old for dynamic workflows - "
    "re-run the install cell, then restart the kernel"
)
```

When the assertion fails in a notebook, run the install again and then restart the kernel.